# Four misconceptions about a linked customer's access token

With linked billing on the Claude API, a request can authenticate with a customer's access token so that the customer's Claude organization pays. The feature is part of Claude Platform OAuth, which is in beta and can change. The other credential involved is your operator service account, the service account that operates your OAuth app.

**"The token works on any endpoint."** Some endpoints don't take it, and Message Batches is one. Such a call returns a `403 permission_error` without an error code. Make it as your operator service account.

**"I can use the token and still pay myself."** Setting `bill_to: "self"` on a request that carries a customer's access token returns a `400 invalid_request_error` without an error code. Requests that you pay for are sent as your operator service account. An organization that Anthropic has limited to billing customers can't pay for requests at all.

**"The token can bill any of my user profiles."** Naming a different user profile on the request gets the same uncoded 400, so name only the profile of the customer whose token you hold. A separate mistake looks identical in the logs: an `anthropic-user-profile-id` header whose ID is malformed or isn't one of your organization's user profiles also returns `400 invalid_request_error` with no code. Sending the customer's user profile ID fixes that one.

**"An ended connection always shows up as a 401."** A connection is the record linking the customer's Claude organization to one of your user profiles. After it ends, any request with its token can get a 401 `authentication_error` or a 403 `user_profile_billing_not_authorized`, in no fixed order, so handle both responses.